# Product spec: a live activity panel for a browser agent

**Purpose.** Operators watch an agent built on Claude's browser use tool (`browser_toolset_20260801`, called through the Messages API with streaming) while it works in a browser that we host. The panel has three areas.

**1. Action feed.** Each row shows one call to a member tool, meaning one of the toolset's actions such as `navigate`, `type` or `left_click`. The first mockup animated the text of a `type` call letter by letter as it streamed. Drop that animation. The toolset streams whole inputs only: a member's `input` reaches us as a single complete `input_json_delta`, with no partial arguments before it. Render each row once, when that delta arrives.

**2. Console and network drawer.** This area mirrors what we return for `read_console` and `read_network`. Both members report only what our browser automation is able to capture, and only from the moment it attached to the tab. Display the attach time at the top of the drawer for each tab, so an operator does not read an empty list as evidence that nothing happened earlier.

**3. "Sent to the API" markers.** Operators have asked which items on screen leave our environment. Use this rule:

| Item | Where it lives |
| --- | --- |
| Browser session | Our environment |
| Downloads and uploaded files | Our environment |
| Screenshots, page text and tab state returned in tool results | API request content |

Mark the third row's items. As request content they follow the standard retention policy, or a zero data retention (ZDR) arrangement for an organization that has one. The tool is ZDR eligible, and restrictions apply to Covered Models.